Deshawn connects Claude Code to five internal MCP (Model Context Protocol) servers. Each one needs its own request headers, so he maintains five nearly identical scripts that differ only in which server they target. Every fix has to be copied five times.

A single `headersHelper` script can do the work. Claude Code 2.1.85 (March 26, 2026) added two environment variables to MCP `headersHelper` scripts: `CLAUDE_CODE_MCP_SERVER_NAME` and `CLAUDE_CODE_MCP_SERVER_URL`. They give the script the name and URL of the server it is running for, which allows one helper to serve multiple servers. Deshawn can point all five servers at one script and branch inside it:

```bash
case "$CLAUDE_CODE_MCP_SERVER_NAME" in
  tickets) ;;  # build headers for the tickets server
  wiki) ;;     # build headers for the wiki server
esac
```

He could branch on `$CLAUDE_CODE_MCP_SERVER_URL` in the same way.